# Worked example: stretching usage in Claude Cowork

Priya uses Claude Cowork, where she describes an outcome and Claude works through the steps, to prepare a weekly sales summary. Her account has the legacy layout with separate **Chat** and **Cowork** options. By midweek she keeps reaching her usage limit.

**Diagnosis.** A Cowork task with many steps, such as reading files and creating a document, draws down more usage than a quick question does. Priya opens **Settings > Usage** (claude.ai/settings/usage) to check where she stands.

**First change: merge what belongs together.** She had been running three tasks: one to read the sales files, one to summarize them, and one to draft the document. All three serve the same outcome, so she now describes them as a single task.

**Second change: separate what doesn't.** She had also been asking about an unrelated travel plan in the same conversation. That request moves to a new conversation.

**Making it repeatable.** Because the summary comes up every week, she considers three Cowork features built for ongoing work:

- A **project** holds folders, instructions, and memory together for recurring work, so the summary's materials stay in one place.
- A **plugin**, once installed, adds skills and connectors for her role.
- A **scheduled recurring task** runs a task on a cadence, which matches a job that repeats weekly.

She creates the project first and then schedules the summary as a recurring task.